The values `"admin_api"`, `"console"` and `"unspecified"` can appear on the entries that Anthropic's Compliance API writes when a workspace-level API spend limit is created or deleted. Code parsing `GET /v1/compliance/activities` should also handle null or a missing value in that position. On both `workspace_spend_limit_created` and `workspace_spend_limit_deleted`, the field holding these values is `request_source`.